Claude Managed Agents (beta) can power a partner's product, and that product should still maintain its own branding. It should not appear to be Claude Code, Claude Cowork, or any other Anthropic product. The rule is broader than the list of disallowed names, since it extends to every Anthropic product. Partners may still reference Claude through allowed forms such as "Claude Agent".